**Create Plugin with cURL**

Create Plugin, `POST /v1/organizations/plugins`, creates an organization-owned Plugin and its first version from a `multipart/form-data` upload. It accepts an Admin API key with the `write:plugins` scope.

```bash
curl https://api.anthropic.com/v1/organizations/plugins \
    -H 'Content-Type: multipart/form-data' \
    -H 'anthropic-version: 2026-10-21' \
    -H "Authorization: Bearer $ANTHROPIC_API_KEY" \
    -F 'files[]=@/path/to/file'
```

The `anthropic-beta: ce-plugins-2026-09-01` header is accepted but not required; a request without it must send `anthropic-version`, as this one does. The Plugins API is available to Claude Enterprise organizations only, not to Claude Platform (Claude Console) organizations or organizations with HIPAA readiness enabled.